**Our support team uses a vendor's customer support tool that runs on Claude, and the vendor told us to apply to Anthropic for zero data retention. How does that work when we aren't the ones calling the API?**

You apply from a link that the vendor provides. Anthropic has a route for companies that use Claude inside a software vendor's product, such as a coding assistant or a customer support tool. The application asks for zero data retention or Enterprise Frontier Safeguards (EFS, currently in beta) on the requests that your company sends through that vendor's product.

This route is meant for companies whose vendor asked them to apply, which describes your situation. A company that no vendor asked should use the standard Enterprise Frontier Safeguards application.